A trainee bookkeeper, two weeks into his first job, is browsing the Claude marketplace for tools related to his trade. He finds an entry with a name he has heard around the office and wonders what kind of product it is and how widely other firms use it.

The entry is Dext. According to its Claude marketplace listing, Dext is a bookkeeping automation platform used by 12,000+ accounting and bookkeeping firms. That figure is the listing's own claim, and it counts firms using the Dext platform, not firms using the connector. What the marketplace offers is a read-only connector that brings a firm's Dext practice data into Claude, so that staff can ask questions across their client portfolio. The trainee could use it only through a Dext practice account, and he would see only the clients that he can already see in Dext.